An agent calling `claude-opus-5-6` through the Claude Messages API may receive one tool-calling response that opens with reasoning and another that contains none. Both are normal under adaptive thinking, the mode set by `"type": "adaptive"` in the `thinking` parameter. Claude can leave out the reasoning for an obvious next step. Code therefore should not assume that the first item of the response content is a thinking block, although that is its position when Claude does produce one.